An operations engineer for a weather-alert service stores the Claude API key in a secret manager. His habit is to copy it out and paste it into terminal commands, and he wants the key to flow straight from the vault to the tool.

Anthropic's `ant` CLI (version 2.0.0, for API version `2026-10-21`) accepts a key on standard input with `--api-key-stdin`:

```bash
op read op://vault/anthropic/api-key | ant --api-key-stdin models list
```

This keeps the value off the command line, where shell history and process listings would show it. That exposure is why 2.0.0 removed the `--api-key` and `--auth-token` flags. An authentication token has a matching flag, `--auth-token-stdin`.

Both flags consume all of standard input. A command that uses either one therefore cannot also receive a piped request body and takes its body from flags.